Before kicking off a Claude Managed Agents session, ask whether the run should produce exactly one result that can be checked against written criteria. A report qualifies, and so does a PR or another single artifact. If the answer is yes, the default first event is `user.define_outcome` instead of `user.message`. A developer who has already chosen the outcome event should not add a `user.message` to start the same session, because a session is started with one of these events only.